A volunteer coordinator for a community running club has three chores waiting on the club's Netlify site. A mapping service needs its key stored safely, a members' area should be limited to the right people, and race sign-ups sent through a web form need gathering in one place. He wonders whether one add-on for Claude could reach all three jobs.

The Netlify plugin's listing in the Claude marketplace names exactly these kinds of work. According to that listing, users can "control all aspects of your site from creating secrets to enforcing access controls to aggregating your form submissions." His stored key corresponds to creating secrets, the members' area to enforcing access controls, and the sign-ups to aggregating form submissions.

He can find the plugin at claude.com/marketplace/plugins/netlify and add it with the "Add to Claude" option.